A developer embedding a sandbox in her desktop app sees a message about an outdated component on a tester's Linux machine and asks whether that machine is now locked out. Her app uses Anthropic Sandbox Runtime (srt) as a library, and srt depends on bubblewrap, whose binary is `bwrap`. The function `checkDependencies()` runs `bwrap --version` and returns a warning naming the version it found when that version is older than 0.5.0. It is a warning, not a refusal; srt supports 0.4.0 and later, though versions before 0.5.0 cannot apply a `denyRead` entry or credential mask to a fifo, socket or device node.

The version command runs once for each path of `bwrap`. The answer, or the fact that there was none, is kept for the life of the process.